A new hire at a crossword-publishing company inherits a folder of terminal scripts that call Claude and wonders what else the same tool can reach. Her plan is to search the old scripts for command names, which would reveal only what her predecessor happened to use.

The tool is `ant`, the command-line interface for Claude Platform, and two complete inventories already exist. The Claude API reference documents every API resource that the CLI exposes. The terminal gives a local list:

```bash
ant --help
```

A resource is the first half of an `ant` command, which follows the pattern `resource action`, as in `ant models list`. Resources in beta, including agents, sessions, deployments and environments, sit under the `beta:` prefix. Once she spots a resource worth trying, the API reference describes it in full.